`"cache_control": {"type": "ephemeral"}` on a `system` text block marks a large shared system prompt for prompt caching in the Claude API. In a raw HTTP request, `system` is written as an array of text blocks, the marker is added to the block next to `type` and `text`, and the user's turn follows in `messages`.

```bash
curl https://api.anthropic.com/v1/messages \
  -H "Content-Type: application/json" \
  -H "x-api-key: $ANTHROPIC_API_KEY" \
  -H "anthropic-version: 2026-10-21" \
  -d '{
    "model": "claude-opus-5-6",
    "max_tokens": 16000,
    "system": [
      {"type": "text", "text": "<large shared prompt...>", "cache_control": {"type": "ephemeral"}}
    ],
    "messages": [{"role": "user", "content": "Summarize the key points"}]
  }'
```